**Glossary: vault vocabulary for Claude Managed Agents**

**Vault.** The store in which Anthropic manages credentials on an agent's behalf and from which it injects them into outbound requests. You make one through the SDK's beta namespace with `client.beta.vaults.create(...)`. An application may keep a single vault for everyone or a separate vault for each tenant or user.

**TAT.** Short for Tool/Tenant Access Token. TATs was the internal name formerly used for vaults.

**Credential.** One secret inside a vault, added with `client.beta.vaults.credentials.create(...)`. There are two categories, and each is keyed differently.

**MCP credential.** A credential for an MCP (Model Context Protocol) server, of type `mcp_oauth` or `static_bearer`. Its key is the server's URL, held in `mcp_server_url`.

**Environment-variable credential.** A credential of type `environment_variable` for CLIs, SDKs or `curl` calls that authenticate through a variable. Its key is `secret_name`, the name of the variable. Self-hosted sandboxes do not support this type yet.

**`vault_ids`.** The array supplied at session creation that links vaults to the session, for example `vault_ids: ["vlt_..."]`. It is the third step of setup, after the vault is created and filled.

**Placeholder.** The opaque string that sandbox code finds when it reads a vaulted environment variable. It stands in for the secret and is not the secret.

**Egress.** The point at which a request leaves the sandbox. Anthropic swaps the placeholder for the real value there, under two conditions: the placeholder is in the request's headers or body, and the destination is one of the credential's allowed hosts.

**Allowed hosts.** The outbound hosts, listed in the credential's `networking.allowed_hosts`, for which substitution may happen.